**Q: The Azure half is ready (managed identity attached, audience registered). What has to exist in my Anthropic organization before the first Claude API call?**

Three resources: a federation issuer that registers your Microsoft Entra tenant, a service account, and a federation rule that matches the Entra token's claims and targets that service account.

To create them, open `platform.claude.com/keys/workload-identity` in the Claude Console, click **Connect workload**, and select the **Microsoft Entra** tile. The wizard walks through all three and creates them for you. If you prefer the Admin API, send it the same values.

One follow-up applies to managed identities: the wizard leaves the issuer's `max_jwt_lifetime_seconds` at `7500`, and you need to raise it to `86400`. That keeps a leaked Entra token exchangeable for longer.